Exhibitors is a Zoom Events API group with six endpoints, each mapped to its own granular OAuth scope in the Zoom plugin for Claude:

| Endpoint | Base scope |
|---|---|
| Create an exhibitor | `zoom_events:write:exhibitor` |
| Get an exhibitor | `zoom_events:read:exhibitor` |
| List exhibitors | `zoom_events:read:list_exhibitors` |
| Update exhibitor for an event | `zoom_events:update:exhibitor` |
| Delete an exhibitor | `zoom_events:delete:exhibitor` |
| List sponsor tiers | `zoom_events:read:list_sponsor_tiers` |

The plugin's reference pairs every base scope with an `:admin` variant.